`max_uses` is the parameter that developers adjust to control multiple-search behavior in the Anthropic API's web search tool. Anthropic's May 7, 2025 announcement, covering Claude 3.7 Sonnet, the upgraded Claude 3.5 Sonnet, and Claude 3.5 Haiku, said Claude can operate agentically and conduct multiple progressive searches. In a progressive search, earlier results inform the queries that follow, which lets Claude do light research and produce a more comprehensive answer. Claude may also refine its queries behind the scenes to deliver a more accurate response.